**`inferenceCredentialHelperWindows` in Claude Desktop on 3P**

`inferenceCredentialHelperWindows` is a string key for Claude Desktop on 3P (third-party mode), named "Helper script (Windows)" in the app and supported since version 2.2553.0. It holds the full path to a script that Windows devices run instead of the one in `inferenceCredentialHelper`, the key for the executable that prints the inference credential. When it is unset, the `inferenceCredentialHelper` script runs on every platform. The key is consent required, so a value from a bootstrap server may need the user's approval first.